**Q: New to litigation support here. Why does Anthropic's litigation-legal plugin devote a whole skill to timelines, and why involve AI in them?**

The chronology skill in the claude-for-legal repository starts from the point that facts happen in order, and it calls the chronology "the spine every narrative hangs on". The narratives it names are the statement of facts in a brief, reserve memos, settlement memos, deposition prep and witness prep. Its case for using AI is practical: building a chronology by hand is slow, and AI is good at structured extraction. The skill attaches a caveat, "garbage-in, garbage-out". It pulls from the sources that the plugin's configuration declares and from whatever the user uploads.